Synthetic test data is the product at a small QA tooling company: its Go backend asks Claude, in asynchronous bulk runs, for huge files of invented orders. Today it requests many small pieces and glues them together with its own code, and the team would prefer far longer single outputs.

The Message Batches API has a beta for this, named `output-300k-2026-03-24`, which raises the `max_tokens` cap to 300,000 for batches. In the Claude Go SDK, the batch goes through `client.Beta.Messages.Batches`, and the beta is named in `BetaMessageBatchNewParams`:

```go
anthropic.BetaMessageBatchNewParams{
    Betas: []anthropic.AnthropicBeta{"output-300k-2026-03-24"},
    // requests omitted
}
```

One check comes before deleting the glue code. The 300,000 cap works only on supported models, and both Claude Opus 5.6 and Claude Sonnet 5.6 are excluded. Batches on those two models do not get the higher cap from this setting.